**Q: My understanding is that n8n shipped its AI Workflow Builder by having Claude output the whole workflow as one JSON file. Correct?**

No. Direct JSON generation was n8n's first attempt, and it proved difficult for models. To solve the problem, the team shifted to a tool-based architecture. In that design, Claude adds nodes (the building blocks of an n8n workflow) one at a time, connects them and configures them through discrete function calls. JP van Oosten, Engineering Manager of n8n's AI team, described the resulting process as "much more digestible for the model." The Claude customer case study on n8n says the change played to the model's strengths.